**Allow with no check** is the riskier of the two **Files over the limit** choices in the beta file checks of Inference hooks (Claude Enterprise). It passes a covered file above **Largest file size (MB)** without a file frame, the message that asks your AI security server for a verdict, so a member can skip inspection by enlarging a file. The other choice, **Block (default)**, refuses the oversized file, except in shadow mode, outside the rollout percentage, or in cases that a file check doesn't cover.